**Q: What does Anthropic's AI impact assessment skill do if Westlaw comes back nearly empty on a regime?**

It reports the thin result and stops. The `aia-generation` skill, part of the `ai-governance-legal` plugin in Anthropic's claude-for-legal repository, has a rule called "No silent supplement." The rule applies when a query to the configured legal research tool, which may be Westlaw, EUR-Lex, regulator sites or a firm platform, returns few or no results for a regulatory regime's risk tiers or triggers. In that case the skill tells Claude to say what was found and go no further. Claude is instructed not to fill the gap from web search or from its own model knowledge unless it has asked the user first.